**Can Claude `git clone` a public repo in the code execution sandbox and install its requirements?**

Neither step will work. The container behind Claude's code execution tool has internet access completely disabled for security, and no outbound network requests are allowed. A clone from a remote host needs such a request.

Installing requirements is blocked for the same reason. Claude can't download or install additional packages at runtime, so code in the sandbox is limited to the pre-installed libraries, which include pandas, numpy, scipy, scikit-learn, matplotlib and openpyxl. Compare the project's dependencies with that set before you plan around it. The tool can process uploaded files, so provide the code or data you need as uploads.